`OfUserMessage` is the field of `anthropic.BetaManagedAgentsEventParamsUnion` that carries a user message to a Claude Managed Agents session in the Anthropic Go SDK (beta namespace). It points to a `BetaManagedAgentsUserMessageEventParams`, whose `Content` slice holds blocks; a text block goes in `OfText` as a `BetaManagedAgentsTextBlockParam`. The union is placed in the `Events` slice passed to `client.Beta.Sessions.Events.Send`.

```go
_, err = client.Beta.Sessions.Events.Send(ctx, session.ID, anthropic.BetaSessionEventSendParams{
    Events: []anthropic.BetaManagedAgentsEventParamsUnion{{
        OfUserMessage: &anthropic.BetaManagedAgentsUserMessageEventParams{
            Content: []anthropic.BetaManagedAgentsUserMessageEventParamsContentUnion{{
                OfText: &anthropic.BetaManagedAgentsTextBlockParam{
                    Text: "Review the auth module",
                },
            }},
        },
    }},
})
```

Open the session's event stream before making this call.